GitLab, Amplitude, Stripe and Vercel each have a Claude Tag connection guide, and each sits in its own category: GitLab under Code, Amplitude under Product analytics, Stripe under Billing and Vercel under Deployments. Every one of these guides explains to an admin how to create the credential under a dedicated account for Claude, what to paste into the connect form, and which **Allowed websites** value to enter.